**TRES told me something "does not exist for organization" when I tried changing a wallet's settings. I'm guessing the internal account ID isn't in this org?**

That guess is correct. According to the tres-settings-management skill in the TRES Finance plugin for Claude Code, the error "does not exist for organization" means that the internal account ID was not found in that org. The fix is to verify the wallet address and re-resolve it, which means looking up the ID again from the address:

```graphql
query {
  internalAccount(identifier: "0x...") {
    results { id name identifier parentPlatform }
  }
}
```

Use the returned `id` as `internalAccountId`.